**Button in a Claude Code mod pane: what props, and how do I bind a key to it?**

`Button` takes props such as `key`, `label`, `hotkey`, `plain`, `dimColor` and `onPress`. Use `hotkey` for the key binding, and put your logic in `onPress`, the callback that runs when the button is pressed. Get the element from `$.ui.resolve(e)` within your `ui.render` hook:

```javascript
const { Button } = $.ui.resolve(e)
const addOne = Button({
  key: 'more',
  label: 'Add one',
  hotkey: 'a',
  onPress: async () => {
    count += 1
    $.ui.invalidate('ui.render')
  },
})
```

Include `addOne` in the tree your hook returns. In a pane opened with `focus: true`, pressing `a` raises the module-level `count`, and the `$.ui.invalidate` call asks Claude Code to run the hook again.